Anthropic's Prompt Engineering Interactive Tutorial - Bedrock Edition is a course kept in the `prompt_engineering_interactive_tutorial/AmazonBedrock` folder of the anthropics/courses repository on GitHub. Its README states the intent directly: to provide "a comprehensive step-by-step understanding of how to engineer optimal prompts within Claude, using Bedrock." The subject is prompt engineering, meaning the writing and troubleshooting of prompts for Claude, and this edition teaches it through Amazon Bedrock.